A developer who code-signs a Windows app built on the Zoom Meeting SDK has to leave eight SDK files untouched, neither re-signing them nor adding a new digital signature. Five of the names begin with `Cpt`: `CptControl.exe`, `CptHost.exe`, `CptInstall.exe`, `CptService.exe` and `CptShare.dll`. The other three are `zzhost.dll`, `zzplugin.dll` and `aomhost64.exe`. The Zoom plugin's deployment guide, kept in Anthropic's knowledge-work-plugins repository, calls this group the protected files.